**Q: If advisor output is redacted in Claude Managed Agents, can I still monitor and price the consultation?**

Yes. Redaction replaces the advice from the advisor (the stronger model your agent consults mid-turn) with placeholder blocks, but everything structural remains visible: the advisor thread, its status transitions, its timing and its usage. With the Python SDK and the `managed-agents-2026-04-01` beta, take the thread ID from the `session.thread_created` event whose `agent_name` is `anthropic.advisor`, then retrieve the thread:

```python
thread = client.beta.sessions.threads.retrieve(
    thread_id,
    session_id=session.id,
    betas=["managed-agents-2026-04-01"],
)
print(thread.status, thread.usage.input_tokens,
      thread.usage.output_tokens, thread.usage.list_cost.amount)
```

A completed consultation has the status `terminated` and stays retrievable. The `list_cost` amount is an integer string in minor units of USD, so `"131"` means $1.31.